Running `ant auth login` launches your browser so that you can sign in to Claude Platform from the `ant` CLI, the command-line tool for the Claude API.

```bash
ant auth login
```

The first sign-in includes up to two choices. People who belong to more than one organization select an organization first. After that comes the selection of a workspace. A member of a single organization goes straight to the workspace choice.